To prove that a freshly deployed bucket works, a developer at a pottery-class marketplace starts writing a script that uploads a file, fetches it and removes it. For a customer-held Amazon S3 bucket with Enterprise Frontier Safeguards (EFS), the "Test setup" button in the Claude Console already runs that kind of probe from Anthropic's side.

"Test setup" and later checks use the role `anthropic-efs-${RoleDigest}-verify`. Its `ProbeUnderVerifyPrefix` statement allows `s3:PutObject`, `s3:GetObject`, `s3:GetObjectVersion`, `s3:DeleteObject` and `s3:DeleteObjectVersion`, only under `verify/*` and `safeguards-data/verify/*`. One small test object is written, read and deleted there. The verify role also reads the bucket configuration.

The checks try the roles too, and some tries are meant to be refused. If another company supplied the `OrganizationId`, that company presses "Test setup" once it is told that the deploy is done.